A product manager at a podcast studio has four ideas on his whiteboard: a branded desktop app for guest calls, an unattended program that sits in on calls, direct access to the sound and picture, and saved recordings. He wants to know whether one toolkit covers them all on Windows.

According to the zoom-meeting-sdk-windows skill, in the Zoom plugin of Anthropic's knowledge-work-plugins repository, the Zoom Meeting SDK for Windows is a C++ native SDK designed for four uses that match his list:

- **Desktop applications:** native Windows apps with full UI control.
- **Headless bots:** programs that join meetings without a UI.
- **Raw media access:** capturing or sending audio and video streams.
- **Local recording:** recording meetings locally or to the cloud.

The skill says that features such as audio, video and recording all follow the same three-step programming pattern, which his developers can learn once.